**Three explanations for a recheck that fails**

"Nobody touched anything," insists the platform team at a ticket-resale marketplace. Their AWS account is linked in Anthropic's Verification Portal, yet refreshing it now returns "Couldn't verify access", and the team lead has to explain how that can happen.

A deleted permission is only one of three possibilities. When a refresh of a linked cloud account reports this message, the access might have been:

- removed,
- set up in a way that the portal no longer accepts, or
- never set up.

The second and third cases fit a team that changed nothing. The remedy is the same for all three. On the **Linked accounts** page, click **Link account**, enter the same account (for a Google Cloud project, its project ID), run the setup shown, click **I've granted access**, and click **Verify**. The account stays linked in the meantime.